**Q: Claude Mythos 5.2 with tools called from code: which clouds?**

Programmatic tool calling, the feature where Claude writes code that invokes your tools in a code execution container, works with Claude Mythos 5.2 through the Messages API on three platforms: the Claude API, Claude Models on Google Cloud (Anthropic managed), and Microsoft Foundry (hosted on Anthropic). Claude Mythos 5.1 and Claude Mythos 5 have the same coverage.

Claude Platform on AWS is the exception. It offers programmatic tool calling, but none of these three Mythos models is listed for it there. If you need to stay on Claude Platform on AWS, choose a listed model such as Claude Fable 5.2, Claude Opus 5.6, or Claude Sonnet 5.6.